Secondary and exploratory objectives get different treatment in the clinical-trial-protocol skill from Anthropic's anthropics/healthcare repository. Each secondary objective is stated clearly, and its endpoint is defined with timing and justified; examples are safety, additional efficacy measures, quality of life and biomarkers. Exploratory objectives, such as mechanistic biomarkers, sub-group analyses or correlative studies, must be clearly labeled as exploratory, which the skill glosses as hypothesis-generating and not powered.